**Can two Zoom Layers modes be active at once?**

It depends on which two. In the Zoom Apps SDK Layers API, only one immersive context can run at a time. Immersive here means the `immersive` view that covers the entire meeting view, used by both Team mode (`person` cutout) and Presentation mode (`rectangle` cutout). Camera Mode, which overlays content on the user's own camera feed, can run simultaneously with Presentation mode. The Layers API reference in the Zoom plugin (anthropics/knowledge-work-plugins) names that pairing, Camera Mode with Presentation mode, as the simultaneous case.